A company says its top 3 customers represent about 40% of revenue, and the investor wants to know whether that is typical or concerning for the sector. Questions like this call for benchmarks, sector growth trends and other current market context, or for historical scenario precedents. Claude can bring these into a financial model when Web Search is enabled. Turning it on is optional in Claude Academy's modeling workflow, unlike the required connections to S&P Global, Daloopa and Box.